**Q: Go SDK: create an org plugin, then list all of them. Method names?**

`New` and `List`, both on the beta service `client.Beta.Organization.Plugins` in the Anthropic Go SDK. `New` takes a context and `anthropic.BetaOrganizationPluginNewParams`, sends POST /v1/organizations/plugins, and returns the created plugin as `*anthropic.BetaPlugin`. `List` takes a context and `anthropic.BetaOrganizationPluginListParams`, sends GET /v1/organizations/plugins, and returns `*pagination.PageCursor[anthropic.BetaPlugin]`, a cursor-paginated page of plugins. Neither method has a plugin ID argument, and each also returns an error.

```go
// newParams is a filled-in anthropic.BetaOrganizationPluginNewParams
plugin, err := client.Beta.Organization.Plugins.New(ctx, newParams)

// listParams is an anthropic.BetaOrganizationPluginListParams
page, err := client.Beta.Organization.Plugins.List(ctx, listParams)
```